A team lead has a stack of detailed, approved specifications and not enough weeks to build them. He asks where an AI tool has been shown to shorten the step between a finished spec and a running feature. At Medgate, a telemedicine provider for Switzerland and Germany, that step was central to a three-month pilot. The consulting firm OWT integrated Claude Code into Medgate's development workflows and concentrated on core implementation processes. The team then used Claude Code to translate detailed healthcare specifications into working features. Anthropic's case study reports that this reduced development time from weeks to days. The input matters to the lead's question: the work described began from detailed specifications, and in the same pilot business analysts used Claude to create technical specifications from stakeholder requirements.